A nightly job on the company build server looked like the obvious home for the Claude script that Thandiwe had been running against her bike-rental booking app. It produced useful code reviews on her desk, so she wanted it running unattended beside the deploy scripts.

The script is Anthropic's orchestration mode example, a Python program for the Claude API in which `claude-opus-5-6` splits a task among parallel subagents. It is deliberately small, and as written it suits local experimentation. Its bash tool takes commands that the model writes and executes them directly on the host machine, with no sandbox in between.

Thandiwe should keep running the unmodified script only in a directory and environment she is comfortable exposing. The build server counts as wider use, so she has to add sandboxing around command execution before she adapts the code for that job.